**Q: I've got a pile of skills and agents in Claude Code and want to see which ones take up the most tokens. Where do I look?**

Run the `/context` command. Claude Code 2.0.74, released December 19, 2025, improved its visualization in three ways. Skills and agents were grouped by source, so you could tell where each one came from. Slash commands were shown in the view. The display was also sorted by token count, which is the part that helps when you are comparing sizes. These improvements to `/context` arrived in 2.0.74, so check `claude --version` if your view looks different.